# Questions from an MCP Maintainer Who Is Considering Moderation

The answers follow SEP-2148, the contributor ladder of the Model Context Protocol (MCP) project, created 2026-01-15 and kept at Final status as a record of the accepted design.

**Can I stay a Maintainer and also become a Community Moderator?**
Yes. Moderators may hold other roles, such as Member or Maintainer, simultaneously. Moderation runs parallel to the technical ladder and nobody needs it as a prerequisite for technical advancement, though the experience is valued for advancement to any role.

**What would the job add to my workload?**
You would watch community channels such as Discord and GitHub Discussions for adherence to the Code of Conduct and give incident reports their initial triage and response. Serious or complex incidents go up to Core Maintainers. You would also coordinate with fellow moderators for consistent enforcement and document each moderation action while keeping incident details confidential.

**How does the project recognize contributors?**
It uses contributor lists such as `MAINTAINERS.md`, GitHub teams for appropriate access, public acknowledgment in release notes and speaking opportunities at community events. Badges on community platforms are included if they are implemented.

**What if I need to give up a role later?**
Any reason is acceptable. Tell the relevant leadership, which is a Working Group Lead, Interest Group Facilitator, Maintainer or Core Maintainer as appropriate. Then help transition the work in progress and move to emeritus status.

**Does emeritus status keep my privileges?**
No. An emeritus contributor is recognized for past contributions and has neither ongoing responsibilities nor ongoing privileges.

**Is there a way back?**
There is. Emeritus contributors may return to active status with abbreviated re-onboarding.